**Get Work Item and List Work Items**

Get Work Item and List Work Items are two read operations among the Claude API's beta Environments Work endpoints. Get Work Item retrieves detailed information about one specific work item, chosen by its `{work_id}`. List Work Items returns the work items in an environment and needs only the `{environment_id}`.

```
GET /v1/environments/{environment_id}/work/{work_id}
GET /v1/environments/{environment_id}/work
```

The first line is Get Work Item and the second is List Work Items.